**What tells a Rust maintainer that MCP code is correct?**

Reading a TypeScript reference implementation tells the maintainer of a Rust SDK for the Model Context Protocol (MCP) little about the correctness of their own code, because it shows just one valid reading of the feature. Executable assertions of the normative requirements answer the question precisely for every language, and when they fail to, the dispute exposes an ambiguous spot in the spec. Such assertions are conformance tests, and this contrast is the reason SEP-2484, created on 2026-03-27, treats a reference implementation alone as not enough.